A general counsel's company has rebranded and started operating in another jurisdiction. He uses several of Anthropic's legal plugins and asks whether he must enter the new details in each one.

In the claude-for-legal repository, company details form one profile shared across all 12 plugins: company name, industry, jurisdictions, practice setting and stage. The `/privacy-legal:customize` skill, from the privacy-legal plugin, tells Claude to write changes to these details to the shared file:

```
~/.claude/plugins/config/claude-for-legal/company-profile.md
```

Because the edit reaches beyond privacy work, the skill also has Claude note: "This change affects all 12 plugins — any plugin that reads your jurisdiction footprint now sees [new value]." He updates the name and the jurisdictions there, one change at a time, instead of repeating them plugin by plugin.